The claude-api skill, Anthropic's skill for writing Claude API code, can help with prompt caching. Anywhere the skill is available, a developer can make this request to Claude:

```
Improve my cache hit rate.
```

The skill then applies prompt caching rules that, according to Anthropic, many developers miss. Knowing when to apply prompt caching is one of the details the skill was built to capture.